To stop Claude from following any organization-wide custom guidance in chat, Claude Cowork, and Claude Code, an Owner saves an empty field. The steps are to delete all the text in the text area and then click "Save changes." This is how organization instructions are fully removed on Team and Enterprise plans, and it requires the Owner role or higher.